**Q: With programmatic tool calling on the Claude API, does the model see every tool result I send back? What language is the script in?**

The script is Python, and the model doesn't see the intermediate results. Claude writes code that calls your tool as a function, and that code may hold several tool calls along with preprocessing and post-processing logic. It runs in a sandboxed container through the code execution tool (version `code_execution_20260120` or later). Each result you supply goes to the running code and is not loaded into Claude's context window. Only when all code execution has finished does Claude receive the final output and carry on with the task. This holds on supported models such as `claude-opus-5-6`.